**Describe, model, render, grade**

To turn an image of a metal part into a 3D model, an app can begin by sending the image to Claude with a request for a detailed description. That description becomes the basis for a second request, in which Claude models the object using the CadQuery library. The app then renders the model. Finally, Claude is asked to grade that rendering against the original image, and any issues get fixed before the process repeats. These four predetermined steps make up the example workflow called "Image to CAD".